An in-house gateway at a video-game studio forwards calls to the Claude API and tags every route with a short note on how data is handled. A tools team has begun uploading concept art and lore documents for reuse, and the gateway's dashboard shows their new route untagged.

That traffic belongs to the Files API, which stores an upload and returns a `file_id` for later requests to cite. Its data handling status applies to the `/v1/files` endpoint and has two parts: not eligible for zero data retention (ZDR), and not eligible for HIPAA. The engineer tags `/v1/files` with both, and notes that files are retained until explicitly deleted or until they reach their configured expiration.

She adds an access note too. Files aren't scoped to a user, conversation or session, so any API key with access to a workspace can reach every file uploaded to it.